Posting a plan to a pull request, or printing it in a CI job, publishes the configured values to everyone who reads that comment or log, unless those values are marked as sensitive. This applies to the beta Anthropic Terraform provider because plan output repeats what you configured. The same values sit unencrypted, as plain text, in Terraform state, sensitive or not. Only write-only arguments stay out of both.